Developers at Noah's agency end every session by typing "please commit and push", and work stays stranded when they forget. Noah operates the runner, the process that executes cloud sessions in their Claude Code self-hosted environment (public beta on Team and Enterprise plans).

A `Stop` hook, which runs when Claude finishes responding, can do the reminding; the runner installs none. Noah saves Anthropic's reference script as `~/.claude/hooks/stop-hook-nudge.sh` on the runner host and makes it executable. It nudges Claude once per turn about uncommitted changes or unpushed commits. He then merges this block into the host's `~/.claude/settings.json`, which the runner seeds into every session:

```json
{
  "hooks": {
    "Stop": [
      {
        "hooks": [
          {
            "type": "command",
            "timeout": 10,
            "command": "\"$CLAUDE_CONFIG_DIR/hooks/stop-hook-nudge.sh\""
          }
        ]
      }
    ]
  }
}
```